A veterinary-clinic software vendor adds a small model, `vet-notes`, to its self-hosted Claude Managed Agents server. The model's output limit is 16,000 tokens, and the developer has set nothing about response length.

The field to set is `max_tokens` in the model's `models.settings` entry. It is the `max_tokens` value of each model call, and it can't exceed the model's output limit. For a model that you add, the default is `64000`, unless the ID is a known model's ID followed by a hyphen and more text. `vet-notes` does not have that form, so it would get `64000`, well above what this model can output. The entry needs an explicit value:

```yaml
models:
  settings:
    vet-notes:
      fast_supported: false
      max_tokens: 16000
```

`fast_supported` appears because an added model with this kind of ID requires it.